The three `claude_tag_*_active_user_count` fields (`claude_tag_daily_active_user_count`, `claude_tag_weekly_active_user_count` and `claude_tag_monthly_active_user_count`) report Slack users active in Claude Tag in the Claude API's Get Activity Summaries response. They are optional. On deployments that do not offer Claude Tag reporting, `GET /v1/organizations/analytics/summaries` leaves them out of each daily entry entirely. Omission is distinct from a null value, which occurs for reasons such as a day with no measured value. The endpoint requires a Claude Enterprise plan and a `read:analytics` key.